With `tool_schema_changed` (kind `tools_changed`), every tool in a Claude API conversation keeps its name, yet the text of a description or schema differs from what was sent before. A date, a refreshed token, a live listing or a version inside a description is enough to break preserved thinking, the check that context ahead of replayed `thinking` blocks is unchanged. Freeze each tool's text for the length of the conversation, store the definitions as they were sent, and replay them exactly.